A veterinary clinic's scheduling assistant calls the Claude API without trouble from one developer's setup, yet the same operation is refused when it runs under the credential a colleague was given. The response is HTTP 403 Forbidden with the error type `permission_error`, and the colleague has wrapped the call in a loop that tries again every few seconds.

That loop cannot help, because a 403 from the Claude API is not retryable. One cause of this status is that the organization or workspace the credential belongs to is not allowed to perform the requested operation. A missing, malformed or revoked key would normally produce a 401 `authentication_error` instead, so the thing to examine is what the credential may do. The fix is to open the Console and check the organization's access and the workspace settings.